**Inherited a self-hosted Claude Managed Agents cluster from someone who left. Nobody wrote down when the environment key dies. Can the cluster tell me?**

Yes, if the key is the one that the Helm charts created. That key lives in the Kubernetes Secret `cma-environment`, in the `cma` namespace where the dispatcher and sandbox pods run. Describe the Secret to see when the key expires:

```bash
kubectl -n cma describe secret cma-environment
```

An environment key is valid for 365 days. Once you have the date, plan the renewal for the key's last 60 days, because the server chart's `helm upgrade` stores a new key only when the current one expires within 60 days.